In a biology lab, a postdoc spent the morning working through manuscript drafts with Claude and hit her cap. The lab manager immediately messaged the other seven members, asking them to ration their use because she assumed they all draw from one shared pot.

The rationing is unnecessary. On the Claude Team plan, usage limits are per member and are not applied to the team as a whole. Each member has their own set of limits, so when the postdoc reaches the usage included with her seat, the limits of her colleagues are unaffected. The other seven can carry on using Claude as usual.

Only the postdoc has run into a limit. If that happens often, the lab can enable usage credits, which let members continue after reaching their included limits.